A benefits analyst reads the extracted text of a plan document and reaches a table comparing in-tier and out-of-tier amounts. The numbers are there, but the sentences look spliced together and he cannot tell which figure goes with which tier.

The doc-extract skill in Anthropic's Claude for Healthcare plugin warns about exactly this. Tables with multiple value columns, such as option A vs option B or in-tier vs out-of-tier, can interleave their columns line by line in the extracted text. Fragments of adjacent cells alternate, and one cell's text can even land mid-sentence inside a neighboring column. According to the skill, values usually survive, but the column a value belongs to can become ambiguous.

When the document does not restate the figure elsewhere, the skill's guidance is to check the original page directly before treating the value as ground truth.